A partner in a construction firm secretly diverted jobs to himself, and an outside consultant helped set up the arrangement. The other partners ask their lawyer whether the helper can be pursued too. The claim-chart skill in Anthropic's litigation-legal plugin addresses this with a template for aiding and abetting breach of fiduciary duty. It lists four baseline elements:

1. Existence of a fiduciary duty
2. Breach of that duty by the fiduciary
3. Knowing participation in the breach by the defendant
4. Damages proximately caused

The first two elements concern the partner as fiduciary. The third concerns the consultant as defendant, whose participation must have been knowing. As with every template in the skill, the list is a baseline. The jurisdiction's pattern jury instruction or governing statute controls and should be confirmed before the lawyer maps evidence to the elements.